`StopSummary()` is the method that ends a running Smart Summary in the Zoom Meeting SDK for Windows example from the partner-built Zoom plugin in Anthropic's knowledge-work-plugins repository. It relies on `m_stopHandler`, the `IMeetingStopSmartSummaryHandler*` that `onSmartSummaryStateStarted` delivered and the example stored earlier. Only if that pointer is non-null does the method call `StopSmartSummary()` on it, and it then resets the pointer to `nullptr`.

```cpp
void StopSummary() {
    if (m_stopHandler) {
        m_stopHandler->StopSmartSummary();
        m_stopHandler = nullptr;
    }
}
```